**Q: If I invite colleagues to a Claude artifact by link, anyone can open it without signing up for anything, right?**

Not quite. An artifact, such as the interactive HTML company newsletter that Claude builds for you, can be shared with a link once Claude has created it, but the people you invite need a Claude account. For a company digest, you can also convert it to PDF for printing or ask Claude to post a condensed version to Slack. If a reader requests changes after seeing the artifact, for example another chart or a new section, you can ask Claude to update the artifact.